# Design note: nightly dependency updates with Claude Code

**Context.** A nightly job updates dependency pins and runs the tests using Claude Code's non-interactive mode, `claude -p`. No person is present while it runs.

**Command.**

```bash
claude -p "Update the dependency pins and run the tests" \
  --permission-mode auto \
  --permission-prompts none \
  --output-format stream-json
```

**Why `--permission-mode auto`.** In auto mode, most actions are reviewed by a classifier instead of by the user, which fits a job with no user watching.

**Why `--permission-prompts none`.** This flag is intended for runs where nobody is available to answer permission prompts, and a scheduled job is a typical case.

**Consequences we accept.** Claude won't be able to call tools that need an answer, because Claude Code removes them; `AskUserQuestion` is one example. If an MCP server sends an elicitation request, Claude Code cancels it unless an `Elicitation` hook supplies the answer.

**Observability.** The job needs a record of what was refused. With `--permission-prompts none` and `--output-format stream-json` together, each denial shows up in the stream as a `permission_denied` system message. The final result message also lists the denials in `permission_denials`, so the job can read that field at the end and report it.

**Alternative considered.** The effect of `--permission-prompts none` ends with the run it is passed to. Setting `permissions.denyInsteadOfPrompting` to `true` in user or managed settings would deny calls that would wait on a permission prompt in later runs too. We kept the flag, since only this one job is meant to run unattended.